`/corporate-legal:customize`, the profile-adjustment skill in Anthropic's corporate-legal plugin (repository anthropics/claude-for-legal), applies only to a profile that has already been set up. If the plugin config does not exist, or if it still contains `[PLACEHOLDER]` values, the skill has Claude say: "You haven't run setup yet. Run `/corporate-legal:cold-start-interview` first — customize is for adjusting a profile you already have." The cold-start interview is the plugin's first-run setup.